A cache breakpoint on the Claude API is set with `cache_control`, and a thinking block (a block holding Claude's reasoning) is not allowed to carry that field. Thinking still reaches the prompt cache indirectly: the block is stored along with the rest of the content that comes before a later breakpoint. Reading those blocks back from the cache has a token count attached. They count as input tokens on each read, although the developer is never shown their content again.